# Worksheet: does the input fit the Voyage AI model?

Anthropic has no embedding model of its own, so Claude-based applications use a vendor such as Voyage AI by MongoDB. Context length, measured in tokens, differs among the Voyage AI models. Compare each input with its limit.

**Row 1: a 22,000-token lease for `voyage-law-2`.** It is too long. This previous-generation model, optimized for legal retrieval and retrieval-augmented generation (RAG), has a context length of 16,000 tokens. Voyage AI's other text embedding models offer twice that. Its vectors always have 1024 dimensions.

**Row 2: a 22,000-token annual report for `voyage-finance-2`.** It fits within the 32,000-token context length. The model is also listed under the previous generation, targets finance retrieval and RAG, and has 1024 as its single dimension.

**Row 3: three inputs of 15,000 tokens each for `voyage-context-4`, without auto-chunking.** The sum is 45,000, which is over the limit. Unless `enable_auto_chunking` is `true`, the tokens of all inputs together can't exceed 32,000.

**Row 4: a 90,000-token handbook for `voyage-context-4`, with `enable_auto_chunking` set to `true`.** It fits, because the setting brings the 120,000-token limit into effect. The previous-generation `voyage-context-3` follows the same rule. Both are contextualized chunk embedding models: each chunk's vector captures the context of the full document, with no manual metadata augmentation. They are called with `contextualized_embed()`, not `embed()`.

**Row 5: which reranker has the longest context?** None stands out. `rerank-3`, `rerank-3-lite`, `rerank-2.5` and `rerank-2.5-lite` each have 32,000 tokens. A reranker is called with `rerank()`, receives a query plus a list of documents, and gives the documents back ranked by relevance to the query.